Starting an incident, posting a status update and generating a postmortem each have their own mode in the Engineering plugin from Anthropic's knowledge-work-plugins repository. To open a new incident, a user runs `/incident-response new [description]`. For a status update the command is `/incident-response update [status]`, and a postmortem drawn from incident data comes from `/incident-response postmortem`. Running the command without any of the three leads Claude, following the incident-response skill's instructions, to ask which phase the incident has reached.